**Asking Claude development questions about code stored on GitHub**

When you want Claude to answer development questions with your actual code as context, and that code lives in a GitHub repository, the feature to use is Claude's GitHub integration. For a single conversation, you add the repository itself. For a Claude project (a set of chats that share the same background documents), you choose particular files and folders from the repository. Either way, Claude gains the ability to read that code.